Claude is twenty tool calls into a dependency upgrade when Ines decides the job deserves more careful reasoning. She would rather not interrupt the turn and lose its momentum.

In a Claude Code terminal session she runs `/effort high` to change the effort level, the balance between token spend and capability. Once `/effort` confirms, the next message she sends runs at the new level. That leaves two choices.

She can wait. The turn in progress may finish at the old level, which is expected, and nothing is needed from her until it ends.

She can also type a short message such as `keep going` and press `Enter` while Claude is still busy. The message is queued without interrupting the turn. Claude receives it when its current tool calls finish, or at the latest when the turn ends, and works at the new level from that point.